**MCP handles and new conversations**

A handle returned by an MCP (Model Context Protocol) tool stays in Claude's conversation. A handle is the ID of a record that the server saved, delivered in a result such as `{"event_id": "7106843b-7d69-4e36-a6c6-1a29a8ff2e0b"}`. Claude reads it from the conversation when it makes later tool calls. In a new conversation, Claude doesn't have the handle, although the record is still saved on the server. The fix is to add a tool that lists the signed-in person's records and their IDs, which lets Claude find the handle again.